**`compaction_control:` (Claude Ruby SDK)**

`compaction_control:` was the Ruby tool runner option for client-side compaction, meaning conversation summaries made through an extra client request. It stopped working in v1.74.0, where passing it raised an `ArgumentError`, and the Ruby SDK for Claude API version `2026-10-21` removes it. Replace it with server-side compaction, a beta feature in which the API writes the summary.

```ruby
# Before
runner = client.beta.messages.tool_runner(
  # ...
  compaction_control: {enabled: true, context_token_threshold: 100_000}
)

# After
runner = client.beta.messages.tool_runner(
  # ...
  betas: ["compact-2026-01-12"],
  context_management: {
    edits: [{type: :compact_20260112, trigger: {type: :input_tokens, value: 100_000}}]
  }
)
```